**Q: The workflow run succeeded, so I figured leftover tool calls on its thread would stay open until I replied. Wrong?**

Wrong, and success is exactly what closes them. In Claude Managed Agents (beta) with async tools, when the server accepts the result of a workflow run's thread, it also ends that thread's scripts and closes their calls. If your client was still working on one of those calls and sends its result later, the request can return 400 once the server has archived the thread. Build your client so that a late result for a run's thread can be rejected this way: the 400 can simply mean that the thread already delivered its result and was archived.